A multi-agent job that Gustavo ran in Claude Code returned a strange result. His log backend holds its API calls and tool results mixed with the day's other activity, and he has been guessing by timestamp which lines belong to the job.

The job was a Workflow tool run, so Claude Code's OpenTelemetry events already label it. The `workflow.run_id` attribute, prefixed `wf_`, appears on the API and tool events emitted by agents that belong to the run. It matches the run identifier reported in the Workflow tool result.

Gustavo copies the identifier from that tool result and filters his events by that one `workflow.run_id` value, which reconstructs the run's API requests and tool results. The attribute is attached to events only, never to metrics, so he needs event export configured, for example with `OTEL_LOGS_EXPORTER=otlp`.